**Briefing: Where Human Attention Goes on a Human-Agent Team**

Anthropic's article "Building effective human-agent teams" (June 24, 2026) describes several ways that teams control what reaches the humans working alongside AI agents.

Escalation can be taught. An Anthropic engineering leader who took on a new team with a big backlog split the work between two sets of agents. The first set read the backlog, checked whether anyone was working on each item and gave unowned items a complexity score. The second created code changes for the items of medium and low complexity. Humans began by reviewing every agent decision and marking the ones that needed their input, and later taught the agents to raise those decisions themselves. Hard tradeoffs therefore always had a human in the loop.

Communication habits came next. When the agents had become more independent, the leader coached them to regard human attention as a scarce resource. He had them group questions so they could be answered in a single pass, restate key context to bring a human up to speed quickly, and cap how many things each person sees at once.

The article records two further approaches. Some people keep an agent whose sole role is deciding how to batch and elevate only the most important communication for human teammates. Others set guardrails on how much work agents should do per day. Such guardrails ensure that humans maintain the skills important to them and that the number of items needing human review stays sustainable.

Proposals for new work are also limited. After humans write down a north star, the team's ambitious long-term goal, they share it with the agents and name which ones may proactively suggest workstreams, since it is unlikely that all of them have the prerequisite skills and trust.